A field app for beekeepers turns hive notes into reports over patchy rural connections. Users see one message, "Something went wrong", whether their signal dropped, the server had trouble or the app sent a malformed request.

The Anthropic Python SDK's error-handling pattern for the Claude API separates these cases by order. Specific exceptions come first, then the general `anthropic.APIStatusError`, and last `anthropic.APIConnectionError` for network failures:

```python
try:
    response = client.messages.create(...)
except anthropic.BadRequestError as e:
    print(f"Bad request: {e.message}")
except anthropic.RateLimitError:
    print("Rate limited.")
except anthropic.APIStatusError as e:
    if e.status_code >= 500:
        print(f"Server error ({e.status_code}). Retry later.")
    else:
        print(f"API error: {e.message}")
except anthropic.APIConnectionError:
    print("Network error. Check internet connection.")
```

Inside the `APIStatusError` clause, a `status_code` of 500 or above counts as a server error to retry later; anything else is reported through `e.message`. A beekeeper without signal now gets the connection message.